**I heard keep-tail compaction is simply incompatible with preserved thinking on the Claude API and has to be replaced. True?**

Replacing it isn't required. Keep-tail and background compaction do lack an append-only client-side form without the `compact-2026-09-04` beta (on-demand compaction), so the rewritten history affects the prefix check, which tests that the conversation before a replayed thinking block is unchanged. Measure the scheme you have, choose `"error"` or `"drop_block"`, and record the decision. When your own code summarizes or cuts older turns, either remove the thinking from the turns you keep or send `prefix_mismatch_behavior: "drop_block"` under `thinking.block_binding`, with the `thinking-binding-controls-2026-08-01` beta header. A planned drop after your own summary is a legitimate use of `"drop_block"`.